Engineering manager Lucía wants to show her team what will land on their pull requests before she switches on automated comments. Will people see why something was flagged, and where?

A comment from Anthropic's Code Review Plugin opens with a "Code review" heading and states how many issues were found. The issues follow in a numbered list. Each gives its reason, such as the rule from a CLAUDE.md guideline file that it violates or the cause of the bug, plus a GitHub link carrying the full commit SHA and a line range. The plugin's sample begins like this, with the SHA shortened for display:

```markdown
## Code review

Found 3 issues:

1. Missing error handling for OAuth callback (CLAUDE.md says "Always handle OAuth errors")

https://github.com/owner/repo/blob/abc123.../src/auth.ts#L67-L72

2. Memory leak: OAuth state not cleaned up (bug due to missing cleanup in finally block)

https://github.com/owner/repo/blob/abc123.../src/auth.ts#L88-L95
```